`CreateSession`, `UpdateSession`, `ArchiveSession` and `DeleteSession` are the four IAM actions to deny on Claude Platform on AWS in order to block every write route under `/v1/sessions`. Denying them does not remove every way of affecting a session. A principal that holds `ProcessEnvironmentWork`, the action used by self-hosted environment workers, remains able to stop a session running in a self-hosted environment.